**Q: I want my very first agent to actually send emails, not just draft them. What will the launch-your-agent skill do when I ask for that?**

It will build it, with a gate. The launch-your-agent skill for Claude Managed Agents has a standing recommendation, which it calls "not a rule", that v0 be read/analyze/draft only. Write-actions into external systems (send, post, merge, delete, place orders) usually ship in a later version behind an `always_ask` permission gate, once the founder trusts the output.

If you explicitly want a write-action in v0, the skill tells Claude to state the recommendation and the reason for it, then build what you choose. The action is wired gated, either with `always_ask` or as a sandbox/paper variant, rather than refused.